No single fixed list of firewall hosts fits every deployment of Anthropic's desktop app on third-party inference. A company using Amazon Bedrock allows different inference hosts than one using Microsoft Foundry, and changing a setting or enabling an optional feature can change the list again. This is how Claude Desktop on third-party (3P) works: its devices must get through the corporate perimeter firewall to whichever hosts their provider, settings, and active features call for.